Six seat-map descriptions for a concert-ticketing app never came back from a bulk run through Claude. The C# console shows only "something went wrong" for each, because that fixed string is all the developer's failure branch prints.

An errored Message Batches result carries an error type, and the Anthropic C# SDK nests it two `.Error` levels deep. `TryPickErrored(out var failed)` on `item.Result` yields the errored result. The path from there is `failed.Error.Error.Type`, and `.Raw()` reads the value:

```csharp
await foreach (var item in client.Messages.Batches.ResultsStreaming(batch.ID))
{
    if (item.Result.TryPickErrored(out var failed))
    {
        Console.WriteLine($"{item.CustomID}: {failed.Error.Error.Type.Raw()}");
    }
}
```

The doubled `.Error.Error` is correct and is not a typo. Each line pairs the error type with `item.CustomID`, the label set when the request was submitted. Canceled and expired results are separate outcomes that this branch skips; `TryPickCanceled` and `TryPickExpired` check for them.